Showing an owner Canva previews that still load means avoiding Canva's short-lived thumbnail links. One route is automatic rendering of the tool result in Cowork's native carousel. Another is calling `POST /exports` for each design and embedding the permanent URL of the export. As a last resort, the reply links to the permanent edit URL for the design:

```
https://www.canva.com/d/{design_id}
```

These options for Claude are set out in canva-creator, a skill in the small-business plugin of Anthropic's knowledge-work-plugins repository.